`amount` in a `BetaSpendSummary`, the per-member effective-limit row in the Claude API's beta organization API, is the effective spend limit. It is a non-negative integer decimal string in the minor unit of the row's `currency`, which means cents for USD, so `"50000"` is $500. The field can be `null`, meaning that no limit applies for the row's `period`. Each period resolves independently, so a limit on another period may still cap the member.

```json
"amount": "50000"
```